Capacity planning for an e-commerce product description pipeline assumed that each request used the limits of one model, whichever wrote the final text. The numbers for the primary model kept coming out too low.

The pipeline uses server-side fallback, in beta (`server-side-fallback-2026-07-01`) on the Claude API and Claude Models on Google Cloud (Anthropic managed), where one request can include attempts on several models. Every attempt that runs counts against its own model's rate limits, even one that declined. If `claude-fable-5` refuses and `claude-opus-4-8` answers, both are counted.

Two cases differ. A turn served by sticky routing, which sends a conversation directly to the fallback model that answered earlier, counts only against that fallback model. An attempt that a rate limit blocks uses no tokens but counts as one request. The planner can total tokens per model from the entries in `usage.iterations`.